**The Windows message loop in Zoom Video SDK samples**

The message loop is a piece of code that, according to the Zoom plugin's samples reference, all Zoom Video SDK Windows samples include. An outer `while (!g_exit)` loop declares a `MSG msg;` and runs an inner loop on `PeekMessage(&msg, NULL, 0, 0, PM_REMOVE)`. Each message retrieved goes to `TranslateMessage(&msg)` and then `DispatchMessage(&msg)`. After the inner loop ends, `Sleep(10)` runs before the next pass.

```cpp
while (!g_exit) {
    MSG msg;
    while (PeekMessage(&msg, NULL, 0, 0, PM_REMOVE)) {
        TranslateMessage(&msg);
        DispatchMessage(&msg);
    }
    Sleep(10);
}
```